**Fast replies, a favorite family and a fallback**

Jun supports an existing helpdesk server that drafts quick replies using the connected app's model. Agents wait on each draft, so speed matters most. Jun likes Sonnet-class models but would accept any Claude model.

A model preferences object in Model Context Protocol (MCP) Sampling, where servers request completions via the client, expresses all of this:

```json
{
  "hints": [{ "name": "claude-3-sonnet" }, { "name": "claude" }],
  "costPriority": 0.3,
  "speedPriority": 0.8,
  "intelligencePriority": 0.5
}
```

The first hint prefers Sonnet-class models, and the second falls back to any Claude model. On the 0 to 1 scale, speed is very important, cost is less important and capability needs are moderate. The client still chooses from its own available models. Since protocol version `2026-07-28` deprecates Sampling, Jun's server should migrate to LLM provider APIs, and new implementations should not adopt it.